Before his team adopts a Claude Code plugin, Tomás, an engineering lead, likes to read what each command declares that it will use. He is looking at the command that saves a session's lessons into the project's memory file.

That command is `/revise-claude-md`, from the claude-md-management plugin in Anthropic's claude-plugins-official repository. The answer sits in the frontmatter, the block between `---` lines at the top of `plugins/claude-md-management/commands/revise-claude-md.md`:

```
---
description: Update CLAUDE.md with learnings from this session
allowed-tools: Read, Edit, Glob
---
```

The `allowed-tools` field lists three tools: Read, Edit and Glob. Tomás can compare that list with the command's job, which is to update CLAUDE.md files with context from the session. The command's instructions also tell Claude to edit only the files that the user approves.